A running Claude Enterprise MCP tunnel stack can be replaced if a new install takes its name. Three situations call for a new one: a stack already occupies the `mcp-tunnel` namespace; under Argo CD, an Application or a previous install's namespace already bears that name (unless you are reusing your files after a compromise); or you simply prefer a different release name. The install name you select must contain `mcp-tunnel`, and for that install alone it serves as the namespace and appears in all commands.